Security Center in Claude Enterprise displays an organization's security settings as a set of controls. Every control shows its current value. A recommended value appears as well, under one condition: one configuration has to be clearly better than the alternatives. The recommendations are guidance based on Anthropic's configuration best practices.